The output template of the digest skill in Anthropic's Enterprise Search plugin fixes the order of a digest. It opens with a title and the list of sources scanned, then Action Items as checkboxes (`~~` marks a tool placeholder):

```
# [Daily/Weekly] Digest — [Date or Date Range]

Sources scanned: ~~chat, ~~email, ~~cloud storage, [others]

## Action Items (X items)
- [ ] [Action item 1] — from [person], [source] ([date])
```

After that come Decisions Made, the topic or project groups with source attribution, Mentions, and Documents Updated.